Devesh writes Python for a research desk and needs bars that begin partway along the axis instead of at zero, so each one shows a price range. The initiating-coverage skill in Anthropic's financial-services repository includes sample matplotlib code for this in its valuation football field chart, which plots one low-to-high range per valuation method. The bar's width is `high - low`, and `left=low` moves its start to the low price. Calls to `ax.axvline` draw the current and target price lines.

```python
ax.barh(i, high - low, left=low, height=0.6,
        color=color, alpha=0.7, label=method)

ax.axvline(x=current_price, color='red', linestyle='--', linewidth=2,
           label=f'Current: ${current_price}', alpha=0.7)
ax.axvline(x=target_price, color='black', linestyle='-', linewidth=2,
           label=f'Target: ${target_price}')

ax.set_xlabel('Price Per Share ($)', fontsize=12, fontweight='bold')
plt.savefig('chart_32_valuation_football_field.png',
            dpi=300, bbox_inches='tight', facecolor='white')
```

The x-axis label is "Price Per Share ($)", and the file is saved at 300 DPI on a white background.